**When turn count, not wording, sets cost per task**

Turn count and the cached prefix that every turn reads again determined what a task cost on tau2-bench retail, so rewording the prompt had no lasting payoff there. One edit freed a turn by looking up orders after login, and that turn became another lookup. Savings came instead from lower effort and the change from Claude Opus 5 to Claude Sonnet 5. These findings are from Anthropic's first search on that benchmark with `hillclimb`, a Claude API skill command.